# Worked example: cleaning up a first `marketplace.json`

A maintainer drafts a Claude Code plugin marketplace at `.claude-plugin/marketplace.json` and runs `claude plugin validate` on the marketplace root, the directory containing `.claude-plugin/`.

```json
{
  "name": "team tools",
  "owner": { "name": "" },
  "plugins": [
    { "name": "formatter", "source": "plugins/formatter" },
    { "name": "formatter", "source": "./../shared/linter" }
  ]
}
```

The draft breaks these rules:

1. The marketplace name has a space, an Error whose message suggests kebab-case. Leaving it empty, naming it `.`, or including `/`, `\`, or `..` would also be Errors.
2. The blank `owner.name` triggers the Error `Author name cannot be empty`.
3. Two entries are called `formatter`, which gives the Error `Duplicate plugin name "x" found in marketplace`. The replacement name can't have spaces, control characters, or bidirectional-formatting characters, and the last two are banned from marketplace names as well. A reserved plugin name that passes as one of Anthropic's own is an Error, while one that only reads that way is a Warning.
4. The first `source` lacks `./`, so the Error is `Invalid string: must start with "./"`. Before Claude Code v2.1.285 it was `Invalid input`, the message for a `source` that matches no type.
5. The second `source` uses `..` to leave the marketplace root, another Error. Symlinking the folder in would draw a Warning that the path was not read.
6. The missing `description` is only a Warning, as an empty `plugins` array would be.

After the linter is moved inside the root, the file becomes:

```json
{
  "name": "team-tools",
  "description": "Formatting and linting plugins",
  "owner": { "name": "Platform Team" },
  "plugins": [
    { "name": "formatter", "source": "./plugins/formatter" },
    { "name": "linter", "source": "./plugins/linter" }
  ]
}
```